An engineer at a ticketing startup tried Claude Opus 4.8 in place of Claude Opus 4.7 for the agent that repairs failing builds. The pass rate looked unchanged, so he plans to stay on the older model.

His comparison tracked only one of two numbers. On Anthropic's 478-problem subset of SWE-bench Pro, a coding benchmark, Claude Opus 4.8 solved the same share of tasks as Claude Opus 4.7 while costing 14% less per solved task. Each model ran once at its shipped defaults, and costs were priced as a customer is billed.

An equal score can still come with a saving. He should rerun his build-repair sample on both models, record total spend along with the number of builds fixed, and compare cost per solved task. If his workload follows the benchmark, Claude Opus 4.8 delivers the same results for less.